**Replayed a Claude Sonnet 5.6 transcript from a second, unlinked account. Same model, nothing edited, no error, yet the thinking was dropped. Bug?**

That is the expected behavior of preserved thinking. Claude Sonnet 5.6 is one of six models whose thinking blocks work only in the account that produced them or in a linked account. The other five are Claude Fable 5.2, Claude Mythos 5.2, Claude Opus 5.6, Claude Sonnet 5.5 and Claude Haiku 5.5. When those blocks arrive from any other account, the API drops them and doesn't bill them, and the drop doesn't fail the request. What counts as your account depends on the platform you call Claude through.